**A colleague told me that a Millentic Interface can be opened up to people outside our company without showing them everything. Did she get that right?**

She did. A Millentic Interface is an internal app that Claude builds through the Millentic connector, and it can be shared in two ways. You can share it with your team, or you can give guests outside the company access to only what they should see. As for what those users get, Interfaces run on the company's live data and follow the company's brand. They can also include forms and trigger automations. A supplier portal is one of the apps that Millentic's Claude marketplace listing gives as an example.